**YouTrack plugin for Claude: knowledge base article tools**

The YouTrack plugin connects Claude to YouTrack, and its reach extends past issues to knowledge base articles. Four of the tools on its Claude marketplace listing deal with articles:

- `create_article`
- `get_article`
- `search_articles`
- `update_article`

The listing's description says that Claude can "search or update knowledge base articles," and the tool list also includes tools for creating an article and for getting one.